`status.healthy` set to `false` is the Admin API counterpart of **Failed last check** in the Claude Console. It applies to an External Storage, Anthropic's record of your customer-owned bucket for Enterprise Frontier Safeguards (EFS, in beta), whose status is `available` or `active`, and it means the bucket didn't pass its latest check. The opposite value is weaker evidence: `true` can remain after the bucket stops working. Keep watching for new objects under `slab/`.